**Error codes of Retrieve a Message Batch**

`claude_code_key_creator_not_member` and `organization_on_hold` are the two error codes listed for the Claude API's Retrieve a Message Batch endpoint (`GET /v1/messages/batches/{message_batch_id}`, beta reference). Each one arrives with HTTP status 400. The code is the value of `error.details.error_code` in the response body. These two are not the only possible failures, since any method can also return the general HTTP errors.